`spend_limit_increase_request_id` is a read-only String under `items.auto_raise` in the `anthropic_effective_spend_limits` data source of the Anthropic Terraform provider. It contains a tagged ID of the form `slir_...`. That ID belongs to the spend-limit increase request whose automatic approval set the limit reported in the row.

```hcl
data "anthropic_effective_spend_limits" "all" {}

output "increase_requests" {
  value = [for row in data.anthropic_effective_spend_limits.all.items : try(row.auto_raise.spend_limit_increase_request_id, null)]
}
```